**Q: Both prebuilt workers for Managed Agents self-hosted sandboxes are interchangeable, right? I picked the CLI one and planned to add an inventory lookup tool later.**

They differ on exactly this point. The `ant` CLI worker has no way to register a custom tool implementation, that is, the code you write to answer the agent's `agent.custom_tool_use` events. To serve custom tools from a prebuilt worker in Claude Managed Agents (beta), you need the SDK worker, so plan to move to it before you add the inventory tool. The SDK worker is `EnvironmentWorker`, which only the Python, TypeScript and Go SDKs have.

Placement matters if you use the sandbox-per-session pattern: in that case, run the SDK worker inside the sandbox.